The `error_code` values defined for the Claude API's web fetch tool number ten. In full, they are `invalid_tool_input`, `url_too_long`, `url_not_allowed`, `url_not_in_prior_context`, `url_not_accessible`, `too_many_requests`, `unsupported_content_type`, `content_too_large`, `max_uses_exceeded`, and `unavailable`. One of them appears in the `content` of a `web_fetch_tool_result` block when the fetch fails, next to `"type": "web_fetch_tool_result_error"`, in a response whose HTTP status is 200.